**Q: Some of our people want to install Claude for Outlook on their own rather than wait for a deployment. Do I need to grant them a special role first?**

They need one role, but they probably have it already. Self-installing Claude for Outlook requires the My Marketplace Apps user role in Exchange Online, and Microsoft turns that role on for everyone by default. So the task is usually not to grant it but to confirm that your organization has not removed it. If it was removed, those users lack what they need to install the add-in themselves; an admin can also deploy it for them from Integrated apps in the Microsoft 365 Admin Center.